Priya is writing her first client for a warehouse inventory server and has hard-coded the names of the server's operations into her app. Each time the backend team adds an operation, she edits her list by hand.

The Model Context Protocol (MCP) lets a client ask the server instead, using the `tools/list` request. It needs no parameters beyond the standard `_meta` fields that accompany every MCP request. It also accepts an optional `cursor` parameter for pagination, which this example leaves out:

```json
{
  "jsonrpc": "2.0",
  "id": 2,
  "method": "tools/list",
  "params": {
    "_meta": {
      "io.modelcontextprotocol/protocolVersion": "2026-07-28",
      "io.modelcontextprotocol/clientInfo": {
        "name": "example-client",
        "version": "1.0.0"
      },
      "io.modelcontextprotocol/clientCapabilities": {
        "elicitation": {}
      }
    }
  }
}
```

With the reply in hand, Priya's client knows which tools the server offers before it tries to use any of them.